**Briefing: the Stats Compass plugin**

Stats Compass is a data science plugin listed in the Claude marketplace on claude.com. Its page is at https://claude.com/marketplace/plugins/stats-compass. The listing describes the plugin in one line: "Multiple data science tools for data loading, cleaning, visualization, and ML workflows".

That description names four areas of work. In general data science usage, the terms mean the following:

- **Data loading** is bringing a dataset into a working environment so that it can be examined.
- **Data cleaning** is correcting or removing faulty, missing or inconsistent records before analysis.
- **Visualization** is presenting data graphically so that patterns are easier to see.
- **ML workflows** are the sequences of steps involved in machine learning, which is what the abbreviation ML stands for.

By its own description, Stats Compass is a collection of several tools rather than a single one, and the collection spans all four of these areas. Cleaning, like loading and visualization, refers to work on data, while the fourth item concerns machine learning.

The marketplace page for Stats Compass carries an "Add to Claude" link, which opens in a new tab.